**Worked Example: An In-Memory Document Server with Two MCP Tools**

This Model Context Protocol (MCP) server follows the document management example in Claude Academy's course "Introduction to Model Context Protocol". It uses version 1 of the MCP Python SDK and offers two tools, one that reads a document and one that edits it.

The first step creates the server and its storage. One call to `FastMCP` builds the server, taking its name as the first argument. All documents stay in memory in a dictionary that maps document IDs to content.

```python
from mcp.server.fastmcp import FastMCP
from pydantic import Field

mcp = FastMCP("DocumentMCP", log_level="ERROR")

docs = {
    "report.pdf": "The report details the state of a 20m condenser tower.",
    "plan.md": "The plan outlines the steps for the project's implementation."
}
```

Next comes the reader, which takes one argument and returns the stored text:

```python
@mcp.tool(
    name="read_doc_contents",
    description="Read the contents of a document and return it as a string."
)
def read_document(
    doc_id: str = Field(description="Id of the document to read")
):
    if doc_id not in docs:
        raise ValueError(f"Doc with id {doc_id} not found")

    return docs[doc_id]
```

The editor performs find-and-replace with three string arguments:

```python
@mcp.tool(
    name="edit_document",
    description="Edit a document by replacing a string in the documents content with a new string."
)
def edit_document(
    doc_id: str = Field(description="Id of the document that will be edited"),
    old_str: str = Field(description="The text to replace. Must match exactly, including whitespace."),
    new_str: str = Field(description="The new text to insert in place of the old text.")
):
    if doc_id not in docs:
        raise ValueError(f"Doc with id {doc_id} not found")

    docs[doc_id] = docs[doc_id].replace(old_str, new_str)
```

To trace a change, call `edit_document` with `doc_id` set to `report.pdf`, `old_str` set to `20m` and `new_str` set to `25m`. A later call to `read_doc_contents` for `report.pdf` returns "The report details the state of a 25m condenser tower." Asking either tool for an ID such as `notes.txt`, which is not in `docs`, raises the `ValueError`.